# Design note: value before credentials in Claude Managed Agents onboarding

The onboarding flow for Claude Managed Agents and the Console quickstart share a philosophy called "value before credentials." A user should get from an idea to a runnable session, meaning a run of the agent, before facing any request for authentication.

## Why the platform allows this order

A developer gives Managed Agents two configurations. The agent config contains tools, skills, model and system prompt. The environment config defines the sandbox and can be shared by several agents. Credentials bind later than either of these, at session setup, in the `sessions.create()` call. Both configs can therefore be designed in full before a single token is gathered.

## Flagging and collecting are separate actions

The onboarding flow handles each credential at two moments:

- **Flagged** during agent design, as soon as the design makes it relevant. If the job involves Linear and the proposal suggests the Linear MCP server, the proposal notes that a Linear API token will be needed at kickoff.
- **Collected** once, at session setup. This is where the credential binds and where a smoke test exercises it.

## What follows for the user

Early flagging means the authentication step holds no surprise, because the user already knows which tokens to bring. Late collection means the request arrives at the point where the credential is used and can be tested. A user who is still deciding whether the agent should talk to Linear or Slack has not yet been asked for a token for either service.